**Q: Isn't the whole point of Thomson Reuters' Claude-powered tools just to look things up faster?**

Speed is only part of it, according to Thomson Reuters CTO Joel Hron. In Anthropic's case study he said, "We're not just providing faster information access—we're delivering a more complete and comprehensive view of all sides of an issue." He sees tremendous value in giving professionals multiple sides and perspectives of complex problems. The case study spells this out by profession: tax professionals come to understand multiple perspectives on complex issues, and lawyers get deeper insights for contract negotiations and legal strategy.